**$1.02 per million document tokens**

A figure of $1.02 for each million document tokens was the total reported in September 2024 for adding Claude-generated context to a chunked corpus. It applied to a specific setup: documents of 8k tokens split into chunks of 800 tokens, with 100 tokens of context generated and prompt caching holding the full document between requests. The number appeared in the Claude Cookbook guide "Enhancing RAG with contextual retrieval" (September 13, 2024) as its cost example for the technique called Contextual Embeddings.